The NIH/FDA protocol template in Anthropic's Clinical Trial Protocol skill sets out what Section 5.5 should say if participants will be compensated or given incentives such as vouchers or gift cards. It asks for the amount, form and timing in relation to study activities, covering both financial and non-financial incentives, and for who will receive them if not the participant. For minors, the protocol states whether the minor or the parent/guardian receives the incentive. For incapacitated adults, it states whether payment goes to the participant or to a legally authorized representative or guardian.